**Our app requests just `openid email` for Claude sign-in. Is there some standing link to the user that we have to tear down?**

There isn't. With signing in with Claude (currently in beta), a sign-in connection between the person and your app is created only when the sign-in includes the `offline_access` scope. Your request leaves that scope out, so no connection exists and the token response has no refresh token.

You can still send the sign-in's access token as `token` in a revocation request. Doing so ends that single token and nothing more. Expect `revoked_connection_ids` in the response to be empty, because there was no connection to end, and make sure that your code doesn't treat the empty value as a failed revocation.